Claude Duet, a research preview for Pro and Max plans in the US, is designed to ask before each purchase it pays for with Shop Pay, Shopify's wallet. After Claude Duet finds the requested item, it asks the user to approve the purchase, and it pays once the user has approved. The design covers every purchase, so Claude Duet isn't meant to buy anything without asking first.